Doubling up on credentials leads to one of two results, depending on the endpoint. Across most of the Claude API, a request bearing an API key plus a customer's OAuth access token is authenticated by the key, and the token's restriction to billing one customer doesn't take effect. A refusal is possible instead in one place, the Models endpoints. This matters for apps on Linked billing, in the Claude Platform OAuth beta, whose client sends both when `ANTHROPIC_API_KEY` is set beside the token.